**How a lower bound reaches Claude when `minimum` is unsupported**

Consider an order quantity that must be at least 100, declared as an integer field with `minimum: 100`. Claude structured outputs doesn't support that constraint, so most Claude SDK helpers send the quantity as an integer with no bound attached. The requirement isn't dropped from the request, since `{minimum: 100}` is added to the description of that same field. Moving a constraint from the schema into the description is part of SDK schema transformation. The Java SDK doesn't apply it and rejects the constraint during local validation.